**Q: New to this. Where do I click to make an admin key for our Claude Enterprise organization?**

As a primary owner or organization owner, you create an Enterprise Admin API key for your organization in claude.ai:

1. Sign in to claude.ai and go to **Organization settings**, then **API**. The direct address is https://claude.ai/admin-settings/api-access.
2. Locate the **Keys** section and click **Create key**.
3. Give the key a name and select its scopes, the permissions it will carry.
4. Click **Create**.

One scope adds a step: when the key includes `delete:compliance_user_data`, you must also click **Confirm and create key**. After creation, copy the secret into your secrets manager, since the full value appears only once.